Zencoder, a provider of AI coding agents, wanted predictable billing more than any other feature of its enterprise platform, according to Anthropic's case study. Its customers had no way to estimate budget and were running out of AI capacity by mid-month. Cost-efficient access to the Opus 4.1 model and Max plan subscriptions let Zencoder provide predictable billing with higher token limits and daily resets.